**`managed-agents-2026-04-01`**

`managed-agents-2026-04-01` is the beta header for Claude Managed Agents self-hosted sandboxes, which execute an agent's tool calls on infrastructure you control. The feature has beta status on three platforms:

- Claude API
- Claude Platform on AWS
- Claude Models on Google Cloud (Anthropic managed)

Google Cloud carries an extra condition. The worker, meaning the process on your side that picks up sessions and runs their tool calls, is code that you write yourself there, and it calls the Environments Work endpoints.